A ferry operator lets Claude query its sailing-schedule server through the Claude Enterprise MCP tunnel stack, installed with Helm. The company has to keep running at the tunnel client limit, and a configuration change is waiting to go out.

At that limit, the rollout must stop an old pod before it starts a new one. The engineer adds `strategy` beneath the `gateway` key that `values.yaml` already has, and then applies the change:

```yaml
gateway:
  strategy:
    type: RollingUpdate
    rollingUpdate: {maxSurge: 0, maxUnavailable: 1}
```

This ordering has a cost if the operator runs a single replica. The cluster then has no connection while a rollout is in progress, and if the replacement pod can't connect, the connection stays down.